A wedding planner is about to send Claude a 42MB slide deck full of venue photos so that it can be reworked, and she wonders whether something that heavy will go through.

It exceeds the limit. For Claude's code execution and file creation feature, the maximum size is 30MB per file. That ceiling covers both directions: files she uploads and files she downloads. Because it is counted per file and Claude can handle several files in one chat, she can split the deck into two smaller files and upload both.

Two cases differ from this rule. Files sent to or saved from connected apps have their own, different limits, so the 30MB figure should not be assumed there. PDFs larger than 30MB can be processed through Claude's computing environment without being loaded into the context window.